**My sync check keeps returning a tool result. Is that a bug?**

*Self-hosted Claude Managed Agents, Python SDK. I ask for the newest event after a turn and see `user.tool_result`, not the sync event.*

That's expected. The request returns the last tool result until your server finishes copying the turn's outputs, and then it returns `session.files_synced`, a preview event. Repeat it:

```python
betas = ["managed-agents-2026-04-01", "self-hosted-files-2026-12-09"]
event_types: list = ["user.tool_result", "session.files_synced"]

for _ in range(60):
    events = client.beta.sessions.events.list(
        session_id, types=event_types, order="desc", limit=1, betas=betas
    )
    if events.data and events.data[0].type == "session.files_synced":
        break
    time.sleep(5)
```

Sixty checks at 5-second intervals give a 5-minute limit. You need one, because a turn that changed no outputs never produces the event. After a timeout, check that you have every file before deleting the session.